**The Principles Behind an Algorithmic Philosophy**

The algorithmic-art skill, found in Anthropic's anthropics/skills repository on GitHub, is a set of instructions for making generative art with p5.js. Before any code exists, it has Claude write an *algorithmic philosophy*, which is a computational worldview that code will later express. Six essential principles govern that document: algorithmic philosophy, process over product, parametric expression, artistic freedom, pure generative art and expert craftsmanship.

Three of the six define what kind of art is wanted. Process over product locates beauty in the execution of the algorithm and holds that each run is unique. Parametric expression says that ideas are carried by mathematical relationships, forces and behaviors, not by static composition. Pure generative art sets the goal as living algorithms, which the skill distinguishes from static images with randomness.

The document itself has a prescribed shape. It runs 4-6 paragraphs, is filled with poetic computational philosophy, avoids repeating the same points, and is output as a .md file. Under artistic freedom, it must leave creative implementation room for the next Claude, the one that interprets it algorithmically. Under expert craftsmanship, it must say repeatedly that the final algorithm should feel meticulously crafted, refined through countless iterations, and produced by someone at the absolute top of their field in computational aesthetics.

Once written, the philosophy dictates what gets built. The skill puts it this way: "The algorithm flows from the philosophy, not from a menu of options." Claude is told to set aside the question "which pattern should I use?" and to ask instead "how to express this philosophy through code?"